When Code sessions vanish from the session list in Claude Desktop, the user has a way to recover those on the same computer. Anthropic's changelog for December 14–18, 2026 introduced it: open the page where all Code sessions are listed and use the option called Find missing sessions, which returns the disappeared sessions to the list.